Thousands of listeners stay logged in to an audiobook app through Claude accounts, with bookmarks stored under the `sub` value from each ID token. The team needs to change the token signing algorithm and has drafted a migration script plus a "please log in again" email.

The switch calls for neither. In Sign in with Claude, a Beta Service that can change during the beta, changing the app's **ID token signing algorithm** in the Claude Console leaves `sub` as it is, so the bookmarks still match. It also doesn't revoke refresh tokens.

What the team does need to cover is scope: the new algorithm applies to refreshes as well as sign-ins, so the code that handles refreshes has to accept it too. The switch takes effect within 2 minutes, and both ES256 and RS256 can appear until then.